Direct local file access is a desktop capability of Claude Cowork, Anthropic's agentic product on paid plans. Claude can read from and write to files on the user's computer, with no manual uploads or downloads. It needs the Claude Desktop app for macOS or Windows, open and connected, because Claude reaches the computer through that app even though the session runs in the cloud.